**Q: First day with Claude Managed Agents! I made a memory store in Python and would love the agent to find our standards doc waiting on its very first run. What call does that?**

Use `memories.create` to seed the store. Seeding means loading reference material before any agent runs; it is optional, and memory stores are in beta. Pass the store's ID first, then a `path` that addresses the memory and the `content` it holds:

```python
client.beta.memory_stores.memories.create(
    store.id,
    path="/formatting_standards.md",
    content="All reports use GAAP formatting. Dates are ISO-8601...",
)
```

Here `store` is the object returned by `client.beta.memory_stores.create`. One memory can hold at most 100 kB, about 25k tokens, so a long standards document should be split across several smaller, focused memories with their own paths.